`client.beta.sessions.events.list` in the Anthropic Python SDK returns the events of a Claude Managed Agents session (beta). Filtering them to `agent.tool_use` events whose `name` is `read` and collecting each `file_path` input shows which files the agent opened with the built-in `read` tool, for example a skill's `SKILL.md` instruction file.

```python
BETAS = ["managed-agents-2026-04-01"]

reads = [
    ev.input.get("file_path")
    for ev in client.beta.sessions.events.list(session.id, limit=1000, betas=BETAS)
    if ev.type == "agent.tool_use" and ev.name == "read"
]
for path in reads:
    print(path)
```